**Label-based upload blocking on claude.ai: what needs to be on, what doesn't, any gaps?**

Inference hooks (Claude Enterprise) can allow or deny an uploaded file by its Microsoft Purview sensitivity labels, also called MIP labels. This uses file checks, which are in beta: with **Check files** on, your AI security server receives a covered file's metadata and sensitivity labels before the file is stored. **Send file content**, the setting that adds the whole file, can stay off.

The gap is coverage. File checks apply to only some uploads on claude.ai. They don't cover every upload or every way that content reaches Claude, so a label rule won't see all material that enters a conversation.